**The lite report**

The lite report is a version of `report.html` in the build-eval workflow for Claude-powered apps. Each per-case row carries a link to that case's trace file, which records the exchange. A reviewer checks the grading by opening two or three traces and reading them. Artifacts, meaning files such as input PDFs or model-written files, are handled separately with this version: their paths must be named in the message that hands the report over.